# Two attributes named `code_execution` in the `anthropic_models` data source

In the Anthropic Terraform provider (`anthropics/anthropic`), the `anthropic_models` data source lists models under `items`, and each model's `capabilities` object uses the name `code_execution` twice. The two attributes answer different questions.

| | `items.capabilities.code_execution` | `items.capabilities.server_tools.code_execution` |
|---|---|---|
| Question answered | Can code that the model runs in the code execution tool call the request's other tools, as in programmatic tool calling and dynamic filtering for web search and web fetch? | Does the model support the code execution tool itself? |
| Position | Directly under `capabilities` | Nested inside `server_tools` |
| Contents | One read-only Boolean, `supported` | One read-only Boolean, `supported` |

The first attribute has the same shape as `async_tools`, `batch`, `citations`, `image_input` and `pdf_input`. Each of these objects contains a single read-only `supported` Boolean and nothing else.

The second attribute is one of three members of `items.capabilities.server_tools`. The other two are `web_search`, which covers the web search tool, and a read-only `supported` Boolean, which is true when the model supports at least one of the two tools.

Two cautions apply to the values under `server_tools`. First, `server_tools.code_execution` and `server_tools.web_search` report true when the model supports at least one version of the tool in question, and not necessarily every version. A true value therefore does not confirm support for one particular version. Second, a supported tool can still be rejected for your organization, for example when an admin has turned web search off.